**Q: Do I need to rebuild my whole Anthropic client just to run a single async Claude stream on different threads in Java?**

No, the executor can be chosen per stream. By default, the Anthropic Java SDK runs async streams on a cached thread pool `Executor` that is dedicated to each client, which is how streaming proceeds without blocking the current thread. To override that for one stream, pass your own `Executor` as the second argument to `subscribe()`:

```java
import java.util.concurrent.Executor;
import java.util.concurrent.Executors;

Executor executor = Executors.newFixedThreadPool(4);
client.async().messages().createStreaming(params).subscribe(
    chunk -> IO.println(chunk), executor
);
```

Here `params` is the request's `MessageCreateParams`. A change for the whole client is made elsewhere, with the `streamHandlerExecutor` method on the client builder.